`python-dotenv` is a Python package for loading a Claude API key from a local `.env` file. Create `.env` in the project directory, add it to `.gitignore` so it isn't committed, and put the key inside:

```
ANTHROPIC_API_KEY=your-api-key-here
```

Install the package:

```
pip install python-dotenv
```

Then load the key in the Python script:

```python
from dotenv import load_dotenv
import os

load_dotenv()
my_api_key = os.getenv("ANTHROPIC_API_KEY")
```

In cloud environments, encrypted secret storage is preferred over a dotenv file.